`plugin_name_taken` is the `409` error that a resent Create a plugin request can return in the Claude Platform Plugins API. When the response includes `details.plugin_id`, get that plugin and apply two tests. First, it must be yours, meaning its `created_by` is an `api_actor` with your key's `api_key_id`. Second, its `created_at` must not be earlier than your first attempt, allowing for clock differences with the server. Go on with the plugin only when both tests pass.